A developer building and shipping software should start with Claude Code, and someone with work to delegate should use Claude Cowork. A person after answers, a brainstorm or room to think out loud belongs in chat, where uploading a file, pasting text or describing a situation produces a reply. This three-way division is the framework for picking a Claude workspace that Anthropic's Austin Lau set out on June 3, 2026.